**Is there a way to get a fresh ID token for someone who signed in with Claude without bouncing them through the Claude login again?**

Yes, that's what a refresh does. In Sign in with Claude, a Beta Service, refreshing gives your app a new ID token, and the user isn't sent back to Claude for it. You need a refresh token first. Enable **Offline access** on the app's **Permissions** tab, and include `offline_access` in `scope` when you start the sign-in. The token response from the code exchange then includes a `refresh_token`, which you store with the user's `sub`.